**Tracking progress through a streaming message in a Claude Code hook**

How many lines land in each call to a Claude Code MessageDisplay hook is not fixed; the streaming of the text decides where one batch stops and the next begins. A script that expects lines to arrive grouped a certain way is therefore unreliable. Two input fields give dependable progress. The zero-based batch number is `index`, so the opening call shows `"index": 0`. The flag that turns `true` once per message, on its closing batch, is `final`.